**Getting the Claude apps gateway image into ECR**

Three files are copied into the Claude apps gateway image in the AWS example of anthropics/claude-code: `claude`, `gateway.yaml` and `rds-global-bundle.pem`. Their paths resolve against the build context, which is why the context is the `aws/` directory, written `..` from `terraform/`:

```bash
docker build --platform=linux/amd64 --provenance=false \
  -f ../Dockerfile --build-arg CLAUDE_BINARY=claude --build-arg GATEWAY_CONFIG=gateway.yaml \
  -t <account-id>.dkr.ecr.us-east-1.amazonaws.com/claude-gateway:<version> ..
```

Pushing requires authentication first, done by piping `aws ecr get-login-password` into `docker login`. The destination of `docker push` is the ECR repository named `claude-gateway`.